Hookify rules respond to unwanted behavior in one of two ways: they warn about it or they block it. Hookify is a Claude marketplace plugin for custom behavioral guardrails, and its rules are defined in markdown files with no code required. The plugin's listing names three example targets for such rules: dangerous bash commands, debug code in production files, and hardcoded credentials.